An amateur programmer who runs a community garden wants an assistant that understands messages like "remind me to check the seedlings in three weeks." She plans to build it in Python on the Claude API and is unsure which pieces she must supply.

The reminder system in the Claude Academy course "Building with the Claude API" is a close model. It relies on tool use, where Claude asks the application to run functions, and it gives Claude three tools:

- `get_current_datetime`, because Claude needs to know the current date and time.
- `add_duration_to_datetime`, which handles date arithmetic because Claude isn't perfect at date and time addition.
- `set_reminder`, which provides a way to set the reminder.

Each tool has a function and a schema describing it. In the course lesson, `add_duration_to_datetime` and `set_reminder` are provided along with their schemas.